**`Raw mode is not supported` during `claude install` before Claude Code 2.1.246**

`Raw mode is not supported` was part of the error that ended `claude install` in Claude Code versions before 2.1.246 under two conditions. The organization's server-managed settings included changes that needed security approval, and the installer ran from a pipe. Those versions tried to show the approval dialog during the install. The dialog needs a terminal on stdin (standard input), but in a command like the following, stdin was the pipe:

```bash
curl -fsSL https://claude.ai/install.sh | bash
```